Drivers describe a strange engine noise to a car-diagnosis app and then wait for likely causes. To fill the gap, the developer makes two calls: a quick one for an outline of "what I'm checking" and a second for the diagnosis.

Streaming thinking summaries does this in one Claude API request. With thinking, Claude reasons through the problem before it answers, and thinking blocks can be streamed with a summary of that reasoning. The app renders the summary in a panel as it arrives and shows the answer afterward. Thinking is stable on the Claude API, on models such as `claude-opus-5-5`.

Showing the summary adds nothing to the bill. Writing it has no charge, and the cost is identical for every `display` value, because the full thinking is billed as output tokens either way. The thinking count, in `output_tokens_details`, comes only with the final `message_delta` event.